**Where's the login page for the Claude Console when you're on Claude Models on Google Cloud (Anthropic managed), and who is allowed in?**

You reach the Claude Console from the Google Cloud console. Of the three predefined IAM roles, `roles/claude.admin`, `roles/claude.user` and `roles/claude.viewer`, only `roles/claude.admin` can open it. A developer who has just `roles/claude.user` can make API calls but must ask someone with Console access for values such as the workspace ID, listed under Settings > Workspaces.

When a task can be done either in the Console or through the API or the `ant` CLI, choose the API or `ant`. Expect limits on administrative automation, though, because most of the Admin API isn't offered on this platform.